Eight ways that accounts payable (AP) can go wrong are written out for Claude in a single file: guessing an illegible total, staging one invoice twice, treating coding approval as payment approval, auto-paying recurring bills, splitting job costs evenly, staging card charges as payables, silently dropping held bills, and creating vendor records from bad name reads. Every entry gives its reason and pairs a bad example with a good one. The file is `gotchas.md`, a reference for the ap-processor skill in Anthropic's Small Business plugin, kept in the `anthropics/knowledge-work-plugins` repository on GitHub.